An async tools session in Claude Managed Agents (beta, select models) typically runs in this order:

1. Your app gives the agent a task.
2. The agent starts a script, short code that Anthropic's servers run, and the script calls a slow tool.
3. While the tool runs, your app sends another message and the agent replies.
4. The tool returns its result to the script.
5. The script gives its output to the agent.
6. The agent answers your app.